# Questions from a front-end developer about MCP servers in Claude Code

MCP, the Model Context Protocol, connects Claude Code to outside tools and services through MCP servers. These questions come from a developer who builds web interfaces.

**Our designs are in Figma. How can Claude see them?**
Connect `figma-context-mcp`. It is the MCP server that exposes Figma designs to Claude.

**Can Claude drive a browser to test what I built?**
Browser automation comes from `playwright-mcp`, which gives Claude that capability for testing and troubleshooting.

**I also need to scrape content from websites. Which server does that?**
Web scraping is the capability that `firecrawl-mcp-server` adds to Claude.

**Do I have to choose only one of these?**
No. The MCP client in Claude Code can connect to multiple servers, and combining the ones that match your development process lets Claude work with the tools you already use. You could set up the Figma, Playwright and Firecrawl servers together.

**What might a wider team setup look like?**
One example combination has a Sentry server that fetches production error details, a Jira server that reads ticket requirements and a Slack server that notifies the team when work is complete.

**We have an internal API. Can it be part of the same setup?**
Yes. Custom MCP servers for internal tools and APIs can be combined with servers from the MCP ecosystem in the same Claude Code workflow.